House style at a knitting-pattern publisher demands metric needle sizes, and the main agent's system prompt says so. Converted patterns still come back in mixed units. The conversion runs as a dynamic workflow on Claude Managed Agents (beta), in which the main agent writes a workflow, including the prompts for the agents that do the pieces, and the rule isn't reaching all of them.

When a rule has to reach every agent, the system prompt can demand that it be passed on verbatim:

```text
Give needle sizes in millimeters only. State this to every agent word for word.
```

Verbatim wording makes the result checkable: search the workflow for the rule's words, such as "millimeters only." The API doesn't return the workflow, so reading it means asking the agent to print it after the work is done. That is a paid turn, and the printout is the agent's copy, not a record.